How much do you want to retire: everything registered for an end user, or one entry? Claude Managed Agents (beta) answers each with its own request, and either one purges secrets. For a single token, send `POST /v1/vaults/{id}/credentials/{cred_id}/archive`, naming both the vault and the credential. For the user's whole set, send `POST /v1/vaults/{id}/archive` with only the vault ID; be aware that future sessions referencing that vault then fail, though running sessions continue.